A guessed match or a misread small label on a floor plan can put one machine's OEE (overall equipment effectiveness) on a different machine in the report. Guarding against that error, Claude is told to make no proposal when a label fits two assets equally and to ask the user which asset is meant. The instruction comes from the floor view setup in the daily-production-report skill of Anthropic's Claude for Manufacturing plugin.